Hannah runs a tutoring marketplace and wants to see, call by call, how her agent would book lessons on a calendar she hasn't connected yet.

Anthropic's launch-your-agent skill, a Claude Code skill for building on Claude Managed Agents, offers a custom-tool mock for founders who want to feel the interaction live. A `custom` tool is defined on the agent with a realistic `input_schema`; for Hannah, the skill's `calendar.create_event` template fits. When the agent calls that tool, the call surfaces as `requires_action`. It is then answered in-session with a stubbed `user.custom_tool_result`, for example:

```json
{"ok": true, "id": "mock_123"}
```

Each call blocks until something answers it, so this style isn't suitable for unattended schedules. Once Hannah's real calendar connector is available, the swap is to replace the custom tool with the real `mcp_toolset` entry.